Linked billing, a beta feature of the Claude Platform, lets third-party platforms have their end customers pay for Claude API usage with no API key shared between them. Anthropic gives coding agents and workflow automation tools as examples of such platforms. End customers keep the Anthropic billing they already have, and they set their own spend limits.